Hana is adding a folder view to a document-automation client and already has a parser for resource listings from Model Context Protocol (MCP) servers. She wonders whether showing one folder's contents means writing a second parser.

Her existing one largely carries over. SEP-2640, the MCP Skills Extension (Final, created 2026-04-23), defines `resources/directory/read` for servers that declare `directoryRead: true`. The request names the directory's URI:

```json
{
  "jsonrpc": "2.0",
  "id": 7,
  "method": "resources/directory/read",
  "params": {
    "uri": "skill://pdf-processing/templates"
  }
}
```

The result has `"resultType": "complete"` and a `resources` array describing the directory's direct children. Its items are the same `Resource` objects that `resources/list` returns, for example:

```json
{
  "uri": "skill://pdf-processing/templates/invoice.md",
  "name": "invoice.md",
  "mimeType": "text/markdown"
}
```

Hana can feed those items to the code that already handles `resources/list` entries.